Two weeks before a seasonal launch, the engineers behind a ski-rental booking service want their infrastructure tooling to hold still. They manage Claude Platform resources through the Anthropic Terraform provider and worry that a fresh install on a build machine could bring in changes at a bad moment.

Their concern is reasonable. The Anthropic Terraform provider is in beta, and during the beta both its resource types and the arguments of those resources can change. The way to control the timing is to commit the Terraform lock file to version control alongside the configuration. With the lock file committed, the team chooses when it adopts the provider's changes. The ski-rental engineers can keep their committed lock file through the launch and take up the changes afterward, when they have time to adjust any resource blocks that are affected.